**Code review: the mention handler in a Slack bot for Claude Managed Agents**

This handler comes from the Claude Cookbook Slack data analyst bot, written with Bolt for Python (Slack's official app framework) and the Anthropic Python SDK.

```python
@app.event("app_mention")
def on_mention(event, say, ack):
    ack()
    channel = event["channel"]
    thread_ts = event.get("thread_ts") or event["ts"]
    question = event["text"].split(">", 1)[-1].strip()
    slack_file = (event.get("files") or [None])[0]
    say(text="On it. Analyzing now.", thread_ts=thread_ts)
    threading.Thread(target=start_analysis, args=(channel, thread_ts, question, slack_file)).start()
```

**Acknowledgement.** Bolt passes `ack` into every handler, and calling it tells Slack that the event arrived. Slack retries whatever goes unacknowledged for three seconds, so `ack()` is the first statement.

**Parsing.** The thread is identified by `thread_ts` when the event has one and by the message's own `ts` otherwise. Mention text arrives as `<@BOTID> question`, and one split on `>` drops that prefix. Only the first attachment is used, and `slack_file` is `None` when nothing was attached.

**Background work.** File upload, Managed Agents session creation and streaming are slow, so they belong in `start_analysis` on its own thread. That function begins by moving the attachment from Slack to the Anthropic Files API, where `client` is `Anthropic()`:

```python
if slack_file:
    resp = requests.get(
        slack_file["url_private"],
        headers={"Authorization": f"Bearer {app.client.token}"},
        timeout=30,
    )
    resp.raise_for_status()
    mime = slack_file.get("mimetype", "text/csv")
    uploaded = client.beta.files.upload(
        file=(slack_file["name"], io.BytesIO(resp.content), mime)
    )
```

The download authenticates with the bot token, the MIME type falls back to `text/csv` if Slack supplies none, and the upload method sits under `client.beta`.

**Checking the result.** Every mention creates a session. A reviewer can mention the bot once, open that session in the Console under Sessions, and watch the full trace.